**Extracting text from `assistant` messages in the Claude Agent SDK (TypeScript)**

An `assistant` message in the Claude Agent SDK contains Claude's response, and its content blocks are found at `message.message.content`. Getting the text takes three steps: check that the message type is `assistant` and that `message.message` is present, find the content block whose `type` is `'text'`, and read that block's `text` property.

```typescript
if (message.type === 'assistant' && message.message) {
  const textContent = message.message.content.find((c: any) => c.type === 'text');
  if (textContent && 'text' in textContent) {
    console.log(textContent.text);
  }
}
```